When a Zoom integration adds, removes, updates or reads calendars in a user's own calendarList, the listed scopes carry no suffix at all. Inserting an existing calendar is `calendar:write:calendar_list`, deleting one is `calendar:delete:calendar_list`, updating one is `calendar:update:calendar_list`, getting one is `calendar:read:calendar_list`, and listing them is `calendar:read:list_calendar_lists`. Admin and master forms are absent. This is the calendar list table under Zoom Calendar in the Zoom plugin's granular scopes reference in anthropics/knowledge-work-plugins.